**Q: I've been managing paid social for years and I'm wary of letting an AI touch spend. My guess is that the Markifact TikTok plugin for Claude just pushes budget edits live on its own. Am I right?**

No, that isn't how Markifact describes it. The listing for TikTok Ads by Markifact, a Claude marketplace plugin, states: "Every change waits for your approval." Per Markifact, the plugin relies on its TikTok Ads MCP to build campaigns, ad groups, and both video and image ads, and to manage budgets, statuses and targeting. A budget edit, a status switch or a new ad group is a change, so by the listing's account it stays pending until you approve it.